Kofi's tutoring app searches Claude's replies for words like "calculate" to guess whether it should run its arithmetic function or show the reply to the student. The guess is often wrong. The Claude API response already carries a direct signal, the `stop_reason` field.

In the Claude Cookbook calculator recipe (April 3, 2024), Python code compares that field with `"tool_use"`, the value indicating that Claude wants a tool to be run:

```python
if message.stop_reason == "tool_use":
    tool_use = next(block for block in message.content if block.type == "tool_use")
    # run the tool, then send the result in a second request
else:
    response = message
```

`message` is what `client.messages.create` returned. When the stop reason is anything other than `"tool_use"`, the recipe makes no second call and treats this first response as the final answer. Kofi can delete his keyword search.